**Q: Walk me through making the remote Microsoft 365 connector read-only for our whole tenant. I can't even find the app in Entra.**

Clear the filter first. For the connector that Claude Desktop on 3P uses, as a Cloud Application Administrator or Application Administrator:

1. In the Microsoft Entra admin center, go to **Enterprise applications** and remove the application type filter next to the search box.
2. Open **M365 MCP Server for Claude**.
3. Go to **Permissions** > **Admin consent**, which shows tenant-wide approvals.
4. For each write scope in the Microsoft Graph list, select it, select **…**, select **Revoke permission**, and confirm.

Check the **User consent** tab for individual grants as well. If your tenant allows user consent, require assignment on the app so that only an administrator can approve its permissions. Revoking also affects claude.ai users in the tenant.